Large or complex system prompts can lead Claude to think more often than a developer wants when adaptive thinking is on (Claude 4.6 and later models, Claude Mythos Preview). Telling Claude when thinking is worthwhile can fix this, for example: "Thinking adds latency and should only be used when it will meaningfully improve answer quality - typically for problems that require multistep reasoning. When in doubt, respond directly." The right tool depends on the model, though. Claude Fable 5.2 needs a lower effort level instead, and Claude Sonnet 5.6 should get `low` effort first.